A software team runs a code-migration agent on Claude Managed Agents. They want its sessions served from US infrastructure, apart from an occasional experimental run. Since they do not write the individual model calls themselves, they see no obvious place to state this.

Managed Agents supports geographic pinning at the agent level. Setting `inference_geo` in the agent's model configuration pins the geography that serves model requests for sessions running that agent. The value `"us"` keeps inference on US-based infrastructure, and `"global"` lets it run in any available geography. For the experimental run, the team overrides the pin for that one session when creating it.

An agent without a pin follows the workspace's default inference geo on each request. The team's other agents can therefore stay unpinned and track that default. `inference_geo` is supported on Claude 4.6 and later models, so the pinned agent needs one of those.